Sight Reading is a plugin listed in the Claude marketplace. It writes new piano sight-reading exercises on demand, at six levels that run from first lessons up to intermediate playing. Each exercise is engraved and delivered as a PDF that can be printed, and playback is included so that the music can also be heard.